A job that swaps in a new list of allowed IP addresses, or one that toggles the Compliance API, changes how a Claude Console organization is protected or monitored. The Admin API therefore classes both as sensitive actions: by default an API key gets a 403 with `api_key_sensitive_actions_disabled`, and an `org:admin` access token is the credential to send. Replacing the allowlist is `POST /v1/organizations/ip_allowlist`, and switching the Compliance API on or off is `POST /v1/organizations/compliance_settings`.